**Worked Example: Marking Up a Draft Initiation Report**

Suppose a reviewer reads a hypothetical draft against the quality checklist of the initiating-coverage skill, which sits in the equity-research plugin of Anthropic's anthropics/financial-services repository. The markup might run as follows.

*A paragraph opens with "Strong revenue."* The checklist says to lead with numbers, and its own example replaces that phrase with "Revenue grew 15% to $1.2B".

*A sentence uses "versus" and a casual aside.* The reviewer changes the word to "vs." and cuts the aside. The style rules call for direct, concise writing in a professional institutional tone, with no informal language.

*The investment thesis has two pillars, and one lacks figures.* The checklist requires 3-5 clear pillars. Each needs specific supporting data and a quantified financial impact. A catalyst that the draft mentions without timing is also flagged, since catalysts must be identified with timelines.

*The ticker symbol is misspelled once, and a chart disagrees with its paragraph.* Both fail accuracy checks. The ticker and company name must be free of typos, and charts must match their text descriptions. The reviewer then confirms that all dates are accurate, that all calculations are verified, and that numbers carry their $ signs, % signs and commas.

*In the Excel model, a hardcoded input appears in black.* Black text is for formulas. The input becomes blue, and links to other sheets should be green. The reviewer also looks for borders, shading, and clear section headers and labels.